For tax and capital gains work in TRES Finance, the report catalog of the tres-report-advisor skill names one go-to report. A Summary Per Year tab shows yearly totals at a glance, and three other tabs accompany it: Summary Per Asset, Summary per Tx Activity and raw_data. The report with these four tabs is Realized Gains & Losses, identified by the API type `EXTENDED_RAW_TRANSACTIONS`.